The network team at a print shop franchise has sent over the company proxy's IP ranges and its port number. The developer of the order-status server, which Claude Enterprise calls through a Kubernetes deployment, has `values.yaml` open and needs the right place for them.

In the Helm chart for an MCP tunnel, the egress policy's Anthropic rule is `networkPolicy.egress.anthropic`. Giving that value the forward proxy's IP ranges and port points the rule at the forward proxy, meaning the network's HTTP proxy and not the stack's own `mcp-proxy`.

Timing matters because this stack is already running. The edit is the first step of finishing the egress policy, which removes the pods' direct route to Anthropic. Make it only after the tunnel client's `doctor` command shows that each pod uses the forward proxy. Then remove the forward proxy's temporary entry from `networkPolicy.egress.mcpServers` and apply the change.